**Letting Claude keep going when a question goes unanswered**

By default, a question that Claude raises in Claude Code through the `AskUserQuestion` dialog stays open until you respond. If you plan to be away and would rather the work proceed, the dialog can continue by itself after idle time, sending any options you selected before leaving. Choose `"60s"`, `"5m"` or `"10m"` for that; the fourth accepted string, `"never"`, is the default waiting behavior. The setting is named `askUserQuestionTimeout`.

```json
{ "askUserQuestionTimeout": "10m" }
```